Budgeting for an agent-driven language port, a finance-minded team lead at a retailer notices that the draft plan assigns the biggest model to every task. Anthropic's July 2026 best practices for code migrations with Claude Code advise against using the largest model for everything. Token spend concentrates in the loops, the repeated rounds of implementing, reviewing and fixing, so those loops should be designed deliberately. Anthropic says smaller models handle the high-volume implementation fan-out well, where many agents translate files in parallel. The largest model should be saved for reviewers and for anything that writes rules other agents will follow. Mike Krieger's Python-to-TypeScript migration illustrates the implementation side: he used Claude Sonnet when he fanned out 12 subagents for the main migration.